**Getting original contract wording back as a list**

Once ranking has selected an agreement, the Claude Cookbook guide "Summarization with Claude" gives `claude-sonnet-5-5` the entire document along with the legal query, using `max_tokens=8192`. The prompt asks for an answer to the query and for the most relevant clauses with their legal language preserved, divided by `---`. That divider lets Python break the reply apart, with `get_text` being the guide's helper for the response text:

```python
clauses = re.split(r"\n\s*---\s*\n", get_text(response).strip())
```

Blank fragments are discarded before the list is returned. The method responsible is `extract_relevant_clauses(doc_id, query)`.